**Q: Last I heard, Claude couldn't lay out a circuit board. Is hardware design still out of reach?**

That was true of earlier Claude models, which could not reliably lay out a board. Anthropic's science team reported trying again with a newer model and a short prompt for a speakerphone. Working in a circuit board company's design software, Claude drew the circuit, laid out the board, designed the case and wrote the firmware. Engineers built the prototype, and it worked with no fixes to the circuit.

Two caveats apply. The prototype was not validated or certified, and Anthropic has a commercial relationship with that company. The story appears in the "Find the limit" lesson of Claude Academy's AI Fluency for Scientists (beta).